**Q: For Claude Managed Agents memory store calls in curl, I just add the memory beta header next to the usual Managed Agents one, right?**

No, sending both returns a 400. Calls to `/v1/memory_stores` and its sub-resources send `agent-memory-2026-07-22` in place of `managed-agents-2026-04-01`. In raw curl, replace the header value for that call and never append to it:

```bash
# /v1/memory_stores and its sub-resources
-H "anthropic-beta: agent-memory-2026-07-22"

# session calls, including attaching a store
-H "anthropic-beta: managed-agents-2026-04-01"
```

The SDKs and the `ant` CLI make this switch automatically. Attaching a memory store to a session counts as a session call rather than a memory store call, so that request keeps `managed-agents-2026-04-01`.